In Claude for Foundation Models (beta Swift package, OS 27 betas), `LanguageModelError.unsupportedGenerationGuide` means that a call with `generating:`, which requests a typed `@Generable` value, was made on a model whose capabilities do not include structured output. The package throws it rather than silently degrading. All compiled-in `ClaudeModel` constants, such as `.sonnet5`, carry the capability.

```swift
// Throws .unsupportedGenerationGuide if the model lacks structured output
let response = try await session.respond(to: "Plan a trip to Tokyo.", generating: Trip.self)
```